**Code review: a chat endpoint that calls Claude with the Python SDK**

*Submitted code*

```python
response = client.messages.create(
    model=model,
    max_tokens=1000,
    messages=messages
)
# the response is sent to the chat client here
```

*Comment 1: the user waits with no feedback.* Nothing reaches the chat client until Claude has produced the whole reply. Generation can take 10-30 seconds, and during that time our users see only a spinner. Please switch to response streaming, where the text shows up chunk by chunk while Claude generates it. The chat will feel far more responsive.

*Comment 2: use the text-only interface.* We display text, so there is no reason to parse stream events by hand. In Anthropic's Python SDK, `client.messages.stream` provides `stream.text_stream`, which yields just the text content.

*Suggested revision*

```python
with client.messages.stream(
    model=model,
    max_tokens=1000,
    messages=messages
) as stream:
    for text in stream.text_stream:
        pass  # Send to client in real application

    final_message = stream.get_final_message()
```

*Comment 3: forward chunks straight away.* Replace the `pass` line with code that pushes `text` to the client immediately. Production applications typically do this over WebSockets or Server-Sent Events. For a quick local test, `print(text, end="")` in the same place shows the reply building up.

*Comment 4: keep the history on the server.* Streaming chunks out does not remove our need for the full reply. After the loop has finished, `stream.get_final_message()` gives us the complete, assembled message object. Note its position: below the `for` loop and inside the `with` block. Use `final_message` for the database write and for the conversation history that the server maintains.